Issue triage and critical bug have precise meanings in the Model Context Protocol (MCP) SDK tier requirements. Issue triage is the act of labeling an issue and determining whether it is valid; it does not include resolving the issue. A critical bug is an issue labeled `P0`, the priority label for core functionality failures and high-severity security problems. The triage and critical bug deadlines of Tier 1 and Tier 2 use these definitions.